**The `org-plugins` directory and same-named plugins**

The system `org-plugins` directory takes precedence in a name clash between plugins. Claude Desktop v7.37095.0 (2026-11-24) changed Cowork and Chat in third-party (3P) deployments so that, when a plugin in that directory and a person's own plugin have the same name, the app loads only the plugin in the `org-plugins` directory.